Retrieving a Zoom cloud recording once a meeting is over calls for the `zoom-webhooks` skill. Looking up OBF/ZAK tokens, which authenticate a bot for external meetings, calls for `zoom-rest-api`, as do scheduling meetings and turning on recording settings at the account level. Both are add-ons in the chain that the partner-built Zoom plugin for Claude lays out for meeting bots. The primary skill in that chain, responsible for joining as a visible participant and controlling raw recording, is `meeting-sdk/linux`.